An incident runbook for linked Claude Enterprise organizations should list one Admin API key per organization, all created in advance. The person to ask is the primary owner of each organization, since a key able to sign members out everywhere (a beta capability) works only where it was made. Responders who start from an email address need `read:members` on that key for the lookup. The scope that authorizes the sign-out itself is `write:members`.